# A warning on release day

Felix is due to submit his team's plugin to the Claude plugin directory this afternoon. His organization has Verified status, and the plugin's MCP server has a `command` that runs an npm package at an exact version, with no lockfile. The developer portal's report shows **Installs code in a way the directory can’t check**, and he wonders whether the release is off.

In this case it is a warning, and he can submit without fixing it. For an MCP or LSP server's own `command`, a lockfile in the root of the plugin folder that pins every package is recommended, not required. The leniency is narrow. The exact npm version remains required, Python still needs `uv run` with `--locked` or `--frozen` and a committed `uv.lock`, hooks, skills and scripts require a lockfile, and any finding marked **Blocking** still stops submission.